"If I paste my lesson drafts into this, will they be used for training?" A middle school history teacher put that question to her school's technology coordinator before trying a new AI tool for her unit on the American Revolution.

For Claude for Teachers, the coordinator can quote Anthropic directly: "Training is off for verified teacher accounts." Claude for Teachers is Anthropic's free offering for verified K-12 educators in the US, and the statement about training applies specifically to accounts that are verified teacher accounts. The practical step for the history teacher is to use a verified teacher account when she works with Claude, since that is the kind of account for which Anthropic says training is off.